**If we get Enterprise Frontier Safeguards through our software vendor, I figure the vendor handles the storage, the key and the reviews for us. What's left on our side?**

More than you expect. With Enterprise Frontier Safeguards (EFS, in beta) through a vendor's product, your company holds its own bucket and its own key. The vendor's part is helping you set them up. Reviewing each Safety Case is also work for your team.

Enterprise Data Controls is one more thing to account for in your planning: it doesn't cover Claude requests sent through a vendor.